On Friday afternoon, an analyst at a travel booking company has to tell her director how the running website tests performed, including how the numbers moved from one day to the next. A developer on her team has also asked for the code behind one test variation.

Reporting and lookup tools in the Wingify plugin for Claude cover these requests. A campaign's report comes through `fetch_campaign_report_tool`, and the day-by-day data report through `fetch_campaign_daywise_data_report_tool`. For a view across her campaigns, she has `get_campaigns_overview_tool`. The developer's request corresponds to `get_campaign_variation_code_tool`, and `get_account_details_tool` is there for account details. These five tools belong to Wingify, a plugin in the Claude marketplace that helps teams analyze experimentation performance and manage testing campaigns directly from Claude.